Hana got a solid first-week plan from Claude for one hire, and three more people start next month with different roles and locations. She doesn't want to rebuild the request each time.

She can save it as a skill, Claude's term for saved instructions for one task. In the same chat, she asks Claude to turn the request into a skill called first-week-plan, and she saves the skill when Claude finishes. She tests it once by opening a new chat in her HR project, typing /first-week-plan with the same details, and comparing the two plans. For each later hire, she first replaces the hiring manager's notes in the project, then types /first-week-plan and the new details. If skills are off for her, she keeps her first message and reuses that instead.